**Slow page loads in the Groups section of Claude Enterprise**

Pages in the Groups section of Claude Enterprise can load slowly when the organization's identity provider sends over all of its groups. The way to avoid this lies on the identity provider's side, where the push should be limited to groups that will be used for role-based access control (RBAC) or spend limits. The mechanism carrying those groups into Claude is SCIM group sync.